**What does `Error: Tool 'wait' not found` mean?**

*I added `{ "type": "wait_20261101", "name": "wait" }` to my tools, Claude called it, and the transcript shows that error. I'm on the Anthropic SDK's tool runner. Typo on my side?*

Your declaration is fine. The tool runner doesn't support async tools, the Messages API feature where your application answers a slow call immediately and delivers the outcome later. The runner treats `wait` as an unknown tool and replies with that error. Registering a handler wouldn't be enough either, because a tool function can't return a running result, meaning a `tool_result` block with `status: "running"`.

Replace the runner with a tool loop of your own that calls the Messages API directly, tracks the open calls, and answers `wait` itself.